**Authenticating a TypeScript agent with a workspace API key**

A TypeScript program can reach Claude Platform on AWS (Anthropic's API with AWS authentication) in two ways. With no key set, it depends on whatever AWS credentials the standard chain finds and signs with SigV4. Assigning a workspace API key to `process.env.ANTHROPIC_AWS_API_KEY` switches it to key authentication. Either way, the variables go in place before the Agent SDK's `query` function runs:

```typescript
import { query } from "@anthropic-ai/claude-agent-sdk";

process.env.CLAUDE_CODE_USE_ANTHROPIC_AWS = "1";
process.env.ANTHROPIC_AWS_WORKSPACE_ID = "wrkspc_01ABCDEFGHIJKLMN";
process.env.AWS_REGION = "us-east-1";
process.env.ANTHROPIC_AWS_API_KEY = "your-workspace-api-key";

for await (const msg of query({ prompt: "What's in this repo?" })) {
  console.log(msg);
}
```

Dropping the key line gives the SigV4 version.